Ten tools make up one Claude marketplace connector for shared team memory. Two of them handle help pages: `docs_search` and `docs_read`. The remaining eight are `recall`, `remember`, `verify`, `work`, `open`, `settle`, `share` and `save`, which deal with the team's facts, notes, tasks and open items. This set belongs to KoalaFix, built for software teams that use more than one AI tool.